**Q: I'm new to the MCP community and curious about Server Cards. How often does the group meet, and where do people chat?**

The MCP Server Card Working Group meets every week in a Working Session that lasts 60 minutes. That meeting is used for technical discussion and for reviewing proposals. On Discord, the group's channel is #server-card-wg, at https://discord.com/channels/1358869848138059966/1399986204405141534. For background, this is the Model Context Protocol group defining what a Server Card is, the document format it must follow, and how clients discover the card for a given server.